**`content[0].text` is unsafe on Claude Opus 5.6**

`content[0].text` reads the first content block of a Messages API response and assumes it holds text. Claude Opus 5.6 has thinking on for every request, so that position may hold a `thinking` block. Stream handlers that treat the first block as text break for the same reason. Code from Claude Opus 4.8, 4.7, 4.6, 4.5 or 4.1 deserves a close look, because thinking is off on those models unless requested. Filter on `type`, as in Python:

```python
for block in response.content:
    if block.type == "text":
        print(block.text)
```